Numerical constraints such as `minimum`, `maximum`, and `multipleOf` are unsupported in Claude structured outputs and return a 400 error with details. The same error comes back for array constraints beyond `minItems` of 0 or 1, and for an external `$ref` such as `'$ref': 'http://...'`. Most SDK helpers can transform a schema that uses unsupported constraints. Some rules differ on Claude 5.5 and earlier models. This array schema stays within the limits:

```json
{ "type": "array", "items": { "type": "string" }, "minItems": 1 }
```